A software consultancy's log collector polls for Claude events and only ever asks for the most recent time window. The developer notices that records of deleted cloud sessions are missing from the collected logs.

In the Compliance API Activity Feed, `ccr_session_deleted` records the deletion of a session in the cloud. It can arrive hours or days after the Compliance API or the organization's retention policy deletes the session's chat. Its `created_at` is the time of the deletion, so it lands in a window the collector has already passed. Querying older windows again and deduplicating on `id` picks it up:

```bash
curl --fail-with-body -sS -G \
  "https://api.anthropic.com/v1/compliance/activities" \
  --data-urlencode "activity_types[]=ccr_session_deleted" \
  --data-urlencode "created_at.gte=2026-04-01T00:00:00Z" \
  -H "x-api-key: $ANTHROPIC_COMPLIANCE_ACCESS_KEY" \
  -H "anthropic-version: 2026-10-21"
```

One case never produces the activity: sessions deleted because a user deleted a scheduled task.